A budget analyst at a government agency was drafting next year's software request. Three teams wanted AI tools from Anthropic: one wanted a workplace plan for staff, one asked about the government offering, and the developers wanted to call the model from their own applications. She needed to know whether public agencies paid list price for any of them.

Anthropic's announcement of October 27, 2026 answered her question. Under a new agreement with the General Services Administration (GSA), government agencies got 40% off three products: Claude Enterprise, Claude for Government, and the Claude API. All three requests on her desk matched a product named in the agreement, so she could apply the same 40% figure to each line of the draft.